Among the tools on the Livestorm plugin's Claude marketplace listing, eight concern people, tags and chat:

```
livestorm_bulk_register_people
livestorm_assign_tag
livestorm_get_person
livestorm_list_people
livestorm_get_event_person
livestorm_list_event_people
livestorm_get_session_person
livestorm_list_chat_messages
```

Six of the names mention a person or people, one mentions a tag, and one mentions chat messages.